The edge-case test suite is an exercise that Anthropic's Founder's Playbook recommends at the Scale stage. The founder identifies one edge case that a generic competitor would definitely get wrong in their vertical and works with Claude Code to build a dedicated test case for it. The playbook specifies that this is not a unit test and that it should be based on a scenario the founder has actually seen. Each similar edge case is added when it surfaces, and the suite becomes "a map of your moat."